**How long do session transcripts stick around?**

*I've been running lots of test tasks with Claude Managed Agents, and I just wondered whether the conversation record disappears by itself when the agent finishes. Do I have to tidy up?*

Removing a transcript is up to you. In Claude Managed Agents (beta), a session is what you start in order to run tasks with an agent, and sessions are stateful resources. Their transcripts persist until you delete them, so the records from your test runs stay in place after the work ends.

This note belongs to the feature's data handling terms, under which Managed Agents is not eligible for zero data retention (ZDR), with an exception for self-hosted Managed Agents under Legacy ZDR. The `/v1/sessions` endpoint is among those the terms apply to.